Python refuses to build a prompt for a photography contest's entry captions. The developer pasted a JSON template into an f-string, and Python read its braces as placeholders.

Anthropic's Claude moderation examples are f-strings too, and they write the response template between doubled braces, `{{` and `}}`. Single braces are kept for real values. The message goes inside `<message>` tags. The unsafe categories, the site's list of disallowed content types, are joined one per line and placed between `<categories>` tags.

```python
unsafe_category_str = "\n".join(unsafe_categories)

assessment_prompt = f"""
Determine whether the following message warrants moderation,
based on the unsafe categories outlined below.

Message:
<message>{message}</message>

Unsafe Categories:
<categories>
{unsafe_category_str}
</categories>

Respond with ONLY a JSON object, using the format below:
{{
"violation": <Boolean field denoting whether the message should be moderated>,
"categories": [Comma-separated list of violated categories],
"explanation": [Optional. Only include if there is a violation.]
}}
Do not include markdown formatting or code fences in your response."""
```